A head of product at a meal-kit company runs planning at the start of each week, and the team argues over which fix to build next with little evidence about which would win back the most customers.

The Fullstory connector's listing proposes a scheduled task named "opportunity engine" that suits this rhythm. Every Monday, Claude compares converters (users who completed the goal) with drop-offs (users who left), and ranks fixes by users recovered. That ranking gives the meeting an ordering based on how many people each change could bring back. To use it, she adds Fullstory to Claude and sets the job up as a recurring scheduled task. The listing's case for handing Claude such standing work is that every answer links to the proof in Fullstory, which the team can inspect.